Priya's platform team runs Claude Code through Amazon Bedrock. Her onboarding script exports an extra environment variable on every laptop so that developers can use the mode where a permission classifier handles approvals. A new hire asks whether that line is still needed.

The mode is Claude Code's auto mode, and the variable is `CLAUDE_CODE_ENABLE_AUTO_MODE`. Claude Code 2.1.207, released July 11, 2026, made auto mode available without that opt-in on Bedrock, Vertex AI and Foundry. Priya can run `claude --version` on a laptop to check that it has 2.1.207 or later and then drop the export from her script.

The change also affects teams on those three platforms that kept auto mode off simply by never setting the variable. The release named `disableAutoMode` in settings as the way to turn auto mode off.